The Enterprise Admin Console cannot require developers to sign in to the organization from Claude Code, according to Anthropic's November 20, 2026 beta announcement. Admins who want to force sign-in can do so with a settings file placed on a developer's computer. That file has a side effect: it stops Claude Desktop on the same computer.